A travel-itinerary agent on Claude Sonnet 5 asks for a second opinion on complicated trips. The team's debugging dashboard prints that guidance as readable text next to each booking. They are preparing to run the agent on Claude Sonnet 5.6.

The relevant migration step concerns the advisor, and it has two parts. First, Claude Sonnet 5.6 can reject an advisor, so the team should try their current one in development and replace it if the model rejects it. Second, they should expect encrypted advice. The dashboard panel that prints the advice needs review, since it was built around readable text.

This step applies to Messages API code moving to Claude Sonnet 5.6 from Claude Sonnet 5.5, Claude Sonnet 5, Claude Sonnet 4.6, Claude Haiku 5.5, or Claude Haiku 4.5. It isn't listed for Claude Sonnet 4.5 or Claude Sonnet 4.